**Questions from mobile testing of an MCP App in Claude**

An MCP App is an interactive interface rendered inside a Claude conversation. Testers on phones and tablets often raise the questions below.

*Why does the chat move when I drag up or down on the inline app?*
That behavior is intended. On mobile touch devices, vertical scrolling belongs to the conversation view, so a vertical pan that starts inside an inline app is handed to the conversation scroll. The purpose is to stop a tall widget from trapping the user.

*Do other gestures get redirected too?*
They don't. Taps work normally, and so do horizontal gestures such as swiping a carousel or panning a map.

*Which widths should the test cover?*
Cover everything from the 320pt minimum up to tablet. Content should reflow gracefully across that range, and a fixed-width layout is something to avoid.

*The app has wide margins on both sides. Is that a problem?*
On mobile, yes. Layouts should be full-width, without side margins that waste screen space. The app should still respect safe areas on notched devices.

*Is dark mode optional for secondary screens?*
No. All views must support light and dark themes, and both need testing.

*What is the fix when a color looks wrong in one theme?*
Look for hardcoded colors, which an MCP App should never use. Replace them with the host's style tokens, which adapt to the theme automatically.